**The wrong file was uploaded: how to remove it**

After uploading the wrong spreadsheet to Claude Platform, a developer can take it away with a single request. The call is `DELETE /v1/files/{file_id}`, where `file_id` identifies the unwanted file. If the ID is not at hand, `GET /v1/files` lists the stored files. The removal operation is called DeleteFile and is one of the endpoints of the Claude Files API, which works without an `anthropic-beta` header since leaving beta.